**Q: I've run analytics teams for years. What habits did Anthropic think were worth writing down for Claude as an analyst?**

Seven are listed in the Analysis Best Practices Guide of the warehouse skill skeleton, which Anthropic published on June 3, 2026 as an outline of its main data warehouse skill:

1. Clarify the ask before querying.
2. Show the work: filters, inclusions/exclusions and freshness.
3. Clarify denominators.
4. Consider sample bias.
5. Connect to business impact.
6. Run adversarial SQL review, in which a reviewer sub-agent checks every query before the final answer. This one is marked mandatory.
7. Report with provenance, meaning every answer ends with a footer on where the data came from.

The list belongs to "PART 2: HOW TO DO (Follow During Execution)".